Sofia builds internal tools at an architecture firm. Her chat alert says only "bucket problem in eu", and the person who receives it has to dig for the cause. The bucket is the firm's own Cloud Storage bucket for Claude on Google Cloud's Agent Platform.

The Claude API's Get Google-Managed Project Data Controls endpoint (`GET /v1/organizations/providers/google/projects/{project_number}/data_controls`) returns the detail she wants. It is in beta, takes `anthropic-beta: google-managed-data-controls-2026-09-01`, and requires a project her organization has proved it owns.

A region's entry in the enabled `storage` control's `status` map can include `failed_checks`, an array of `BetaGoogleManagedProjectStorageFailedCheck` objects. Each has three fields. `check` says which check failed, such as `label_mismatch`. `message` says what failed and, where she can fix it, what to change. `role` is the kind of access of the Anthropic account that the check concerns, or `null` on other checks. Sofia can put all three into the alert.